**Decision Guide: Where Does a Claude.ai or MCP Question Belong?**

The GitHub repository anthropics/claude-ai-mcp handles MCP (Model Context Protocol) integration in Claude.ai, and it sends several neighboring topics elsewhere. Three questions identify the right destination.

**Is the problem unrelated to MCP?** General Claude.ai issues that have nothing to do with MCP are not covered by the repository. Take them to support.anthropic.com.

**Is it about the protocol's definition or its SDKs?** Both are excluded from anthropics/claude-ai-mcp. Matters concerning the MCP specification itself go to the modelcontextprotocol/specification repository on GitHub. Matters concerning the MCP SDKs go to modelcontextprotocol on GitHub (github.com/modelcontextprotocol).

**Does it match one of the repository's five areas?** Compare the problem with this list:

- Connecting an MCP server to Claude.ai falls under integrations.
- Initialization, reconnection and lifecycle behavior fall under session management.
- SSE, Streamable HTTP and transport changes fall under protocol support.
- The way Claude.ai discovers and invokes MCP tools falls under tool and resource handling.
- Token handling for MCP servers falls under OAuth and authentication.

A match means that the topic is in scope for anthropics/claude-ai-mcp. The place to raise it is the repository's Issues section, which accepts two kinds of entries: reports of bugs with MCP servers or integrations, and requests for new features or improvements.